**A settings checkbox with nothing behind it**

The admin screen of a public library's cataloging tool, written in C#, has a checkbox labeled "let the model reason first." Librarians untick it for simple subject tagging. The developer is adding Claude Sonnet 5.6 and wants to know what to send in the unticked state.

No request value matches that state. Adaptive thinking is always on for Claude Sonnet 5.6, and it can't be disabled. A request uses it in either of two ways. It can omit the `thinking` field, which is named `Thinking` in the C# and Go SDKs, or it can send this value:

```text
thinking: {"type": "adaptive"}
```

The Claude Sonnet 5.5 off setting, `thinking: {"type": "between_tools"}`, returns a 400 error on Claude Sonnet 5.6. For tagging jobs that used to run with thinking off, the tool should move to adaptive thinking at `low` effort.